A credit analyst opens the saved financial data behind a company fact sheet, hoping to copy out the gross margin. She sees only figures straight from the data tools, with no calculated percentages.

This follows a rule in the S&P Global plugin's tear-sheet skill (anthropics/financial-services on GitHub): "Raw values only." The intermediate data files, such as `/tmp/tear-sheet/financials.csv`, store values as the tools returned them. Margins, growth rates and other derived metrics are not pre-computed in those files.

They are calculated in Step 3b, Calculate Derived Metrics, a single calculation-only pass that runs after all data collection is complete and makes no new MCP queries. The results go to `/tmp/tear-sheet/calculations.csv`, where the analyst would find her margin beside its formula and inputs, as in this example row:

```
gross_margin_fy2024,72.4%,gross_profit/revenue,"9524/13159"
```